`sizes` is an optional array of strings on the `Icon` type in the Model Context Protocol (MCP) 2026-07-28 schema. It specifies the sizes at which the icon can be used. Each string should be in WxH format, such as `"48x48"` or `"96x96"`, or should be `"any"` for scalable formats like SVG. If the field is not provided, the client should assume that the icon can be used at any size.

```json
{
  "src": "https://example.com/icon.png",
  "sizes": ["48x48", "96x96"]
}
```